An auction house consultant is building a lot-description writer and wants each house to cover its own Claude costs. He has a list of several workspaces and no idea which ones qualify as the place where customer-token requests run.

Linked billing (beta on Claude Platform) calls that place the app's default workspace. Setting it requires the Admin role, and the order matters:

1. Save an operator service account, the non-human account that bills linked customers. The workspace setting appears only afterward.
2. On the app's **Client authentication** tab in the Claude Console, click **Choose workspace** under that account.
3. Select a workspace that isn't archived and that has the service account as a member, then click **Save**.

If he is unsure about memberships, the organization's built-in workspace named **Default** always qualifies, because every service account belongs to it.